A buyer looking for the latest internal comparison of supplier bids has one file to open, because each run is saved over the previous run's copy. The reference for the sourcing event appears in the title, and the reply states the path. Where writing a file is impossible, the full comparison goes into the reply instead and follows the page's order. In Claude for Manufacturing's supplier-quote-request skill, that file is `sourcing-output/bid-comparison.html`.